When a Claude Platform report grouped by project or project tag comes back with a `400` error, a missing end of range is one cause to check. Setting `time_bucket_width`, or grouping by another dimension such as `model`, makes `ending_at` mandatory (`endingAt` in Java and PHP, `EndingAt` in C# and Go). Another cause is mixing in RBAC groups: the Usage and Cost Analytics API rejects these requests if they also group by `rbac_group_id` or filter with `rbac_group_ids`. Both rules are part of the `analytics-usage-cost-2026-08-24` beta.